A plant with no ERP connection can still prepare a supplier quote request from a drawing upload and pasted quantities, but the package stays blocked until a person confirms the drawing revision. Lacking NetSuite or Infor M3, the check against the item master has nothing to compare with and is marked unverified. Usage volumes are requested directly, and candidate suppliers are limited to the IDs in the Plant context approved table. This fallback is defined in `supplier-quote-request`, a skill of the Claude for Manufacturing plugin.